**Planning memo: a trial of web and desktop automation with Claude**

To: platform team

Two workflows are candidates for automation. One lives in a web application, and the other needs a desktop with mouse and keyboard. The Anthropic Python and TypeScript SDKs have a toolset for each, both in beta: the browser toolset and the computer toolset. In both cases we supply the driver, the component that actually operates the browser or desktop. Four partners publish drivers, so the trial can begin without writing one.

| Partner | Browser toolset | Computer toolset |
| --- | --- | --- |
| Browser Use | Yes | No |
| Browserbase | Yes (Stagehand driver) | No |
| Daytona | No | Yes |
| E2B | Yes | Yes |

The web workflow has three options: Browser Use, Browserbase and E2B. The desktop workflow has two: Daytona and E2B. If we want a single partner across both workflows, E2B is the only one of the four that fits.

Before the trial, each engineer should read the partner code on GitHub:

- Browser Use quickstart: repository `browser-use/browser-use`, directory `examples/integrations/toolsets-for-claude`
- Browserbase toolset: repository `browserbase/claude-cua-toolset`
- E2B example: repository `e2b-dev/e2b-cookbook`, directory `examples/anthropic-computer-use-orangehrm-js`

One ground rule applies to the web trial. We start on a throwaway browser. Moving to any other browser requires two things first: a URL policy, and a browser profile that is not signed in to any account whose data or actions we would not hand to Claude.